**Getting Claude Tag's BigQuery queries past a perimeter**

To make a blocked BigQuery query from Claude Tag succeed, the perimeter around the data's Google Cloud project must admit Claude's service account, from any source (access level `*`), to `bigquery.googleapis.com`, the BigQuery API, on that project. Results coming back from the previously failed query confirm the change. One cost comes with it: any valid key for the account gets through from anywhere, so a leaked key is not stopped at the perimeter. This configuration is the VPC Service Controls ingress rule for the Claude Tag BigQuery connector.